**Doesn't constructing `EmailSyncService` load the listener files? I assumed `new` did everything.**

It doesn't. In the listeners design of the email-agent demo (anthropics/claude-agent-sdk-demos, TypeScript), the `EmailSyncService` constructor only builds the `EmailAPI` and the `ListenersManager`, the class that loads and runs the event-driven listener scripts. Loading happens in a separate async method, `initialize()`:

```typescript
async initialize() {
  await this.listenersManager.loadAllListeners();
}
```

`loadAllListeners()` clears the manager's current set, reads `agent/custom_scripts/listeners`, and imports each `.ts` file whose name doesn't start with `_`. A file is registered only if it exports both `config` and `handler` and its `config.enabled` is true. Await `initialize()` before you call `syncEmails()` so the manager has listeners to run.